**Q: Is there a quick rule for knowing which types a given Claude messages call expects in C#? I review a lot of pull requests and want something I can check by eye.**

Read the client path. In the Anthropic C# SDK, a call that begins with `client.Messages` uses the non-beta types from `Anthropic.Models.Messages`. A call that begins with `client.Beta.Messages` uses the types from `Anthropic.Models.Beta.Messages`. During review, see whether `Beta` appears in the call path, then confirm that the imported namespace agrees. `BetaMessage` and the `BetaTool*` classes belong with `client.Beta.Messages.*`, for example, while `TextBlock` and `ToolUseBlock` from the non-beta namespace belong with `client.Messages.*`.